**Q: Listing local sessions with Anthropic's Compliance API: which route, and how far does it reach?**

The route is `GET /v1/compliance/apps/sessions/local`. It lists local sessions across the organizations that the key may read, so its reach is set by the access of the key making the request. The path has no organization placeholder.

```
GET /v1/compliance/apps/sessions/local
```

Remote sessions, meaning Cowork sessions that run in Anthropic-managed cloud environments, have their own listing at `GET /v1/compliance/apps/sessions/remote`, which likewise spans the organizations the key may read.